**Minutes: applied AI team planning meeting, July 21, 2026**

**Item 1. Legacy Workbench.** Ines reported the July 17 notice: access to the legacy Workbench in the Claude Console (platform.claude.com/workbench) would end on August 17, 2026. The updated Workbench (platform.claude.com/playground) did not support saved prompts, variables or evals. Tomas asked where exports were offered. Ines said from the banner and under **Organizational Settings**. *Action: Ines to export the support-bot evals before August 17.*

**Item 2. Prompt tooling script.** The team's build step called three experimental prompt tools APIs: `/v1/experimental/generate_prompt` to generate prompts, `/v1/experimental/improve_prompt` to improve them and `/v1/experimental/templatize_prompt` to turn them into templates. All three were being retired along with the Workbench on the same date, and requests would return an error after removal. *Action: Tomas to remove the step so builds keep passing.*

**Item 3. System messages inside a conversation.** Noor wanted to add a system message partway through long support chats. She cited the July 15 entry, which corrected earlier availability notes: mid-conversation system messages were available on Claude Fable 5, Claude Mythos 5 and Claude Opus 4.8, through the Claude API, Claude in Amazon Bedrock and Claude Models on Google Cloud (Google managed). No beta header was required. The team's Claude Opus 4.8 deployment on Bedrock was covered. *Action: Noor to prototype.*

**Item 4. Dreams.** Tomas noted that Dreams, a feature in research preview, had added Claude Fable 5 and Claude Sonnet 5 to its supported models on July 10. Noor pointed out that the model lists differed: Claude Fable 5 appeared in both announcements, while Claude Sonnet 5 was named only for Dreams. *No action.*